A proxy operator who wants to group Claude Code's API traffic by session can read a request header instead of inspecting each body. The header for this purpose is `X-Claude-Code-Session-Id`, introduced in Claude Code 2.1.86 on March 27, 2026. When the problem is a request that timed out, the relevant header is `x-client-request-id`, which version 2.1.84 added on March 26, 2026 as a debugging aid.